Checking a photo's size on disk is not enough when the cap is 5 MB base64-encoded, since the figure to compare is the encoded one. A developer facing this cap also has to embed each image as base64 in the request, as no other source type is accepted, and keep the whole request within a lower total size. These are the terms of vision, Claude's image input, in the Messages API on Amazon Bedrock, where it is available for all Claude models.